**Q: Naming doesn't matter for a Claude Code plugin's settings file, right? I was going to use a plain `.md` file in a folder of my own choosing.**

It does matter, according to the plugin-settings skill in the plugin-dev plugin (anthropics/claude-plugins-official). The skill's rules are to use the `.claude/plugin-name.local.md` format, to match the plugin's name exactly, and to use the `.local.md` suffix for user-local files. A plugin named my-plugin therefore uses `.claude/my-plugin.local.md`.

Your plan runs into two of its three warnings. The skill says not to use a directory other than `.claude/`, and not to use `.md` without `.local`, because such a file might be committed to git. The third warning is against inconsistent naming.